# Troubleshooting: Claude Prompt Caching Doesn't Seem to Work

**Symptom.** A Claude API request has a cache breakpoint (a block whose `cache_control` field is `{"type": "ephemeral"}`), but repeated requests show no sign of reusing cached work, and the API returns no error.

**Check 1: Is the content long enough?** Prompt caching has a minimum length, and the number varies by model. With Claude Haiku 4.5, the content must reach at least 4,096 tokens. That threshold is measured against the total of all the messages and blocks being cached, so no single block has to reach it alone. A greeting like "Hi there!" falls far short.

Content under the minimum fails silently: Claude processes it without caching and reports nothing wrong. Inspect the response's `usage` to confirm. If `cache_creation_input_tokens` and `cache_read_input_tokens` are both 0, the content was neither written to the cache nor read from it.

**Check 2: Did anything change before the breakpoint?** A follow-up request reads from the cache only when its content matches the earlier request exactly, up to and including the breakpoint. Inserting a single word such as "please" is enough to invalidate the cache, and Claude then reprocesses everything. Compare the two requests closely.

**Check 3: How much time passed?** By default the cache lasts 5 minutes, so a request sent after that window cannot use it. If your requests are spaced further apart, a 1-hour cache duration exists, at a higher price for cache writes.